**"Notes on confidentiality" in `matter.md`**

"Notes on confidentiality" is the last heading in the `matter.md` template used by the matter-workspace skill of Anthropic's employment-legal plugin (claude-for-legal repository). A matter's confidentiality level is standard, heightened or clean-team, and for the latter two this heading records why. It also states who may see the matter files and whether reading across matter folders is allowed. The template's placeholder reads:

```markdown
[If heightened or clean-team, describe why. Who may see matter files. Whether cross-matter context is permissible even if globally on.]
```